**Route A and Route B compared: running Binder Gauntlet on a GPU machine or a cluster**

Binder Gauntlet, the miniprotein binder design workflow in Anthropic's `anthropics/life-sciences` repository, runs either on a GPU machine (Route A) or on a cluster (Route B). Its step catalogue, `steps.md`, applies the same steps to both.

| | Route A | Route B |
|---|---|---|
| A GPU step is | one tool run in the working folder | one batch job |
| Paths are relative to | the working folder | `/work` inside the job |
| Overhead that favours batching | model loading | model loading, plus scheduling and image start-up for every job |

**What the cluster adds.** In step 0, target preparation, Claude Code trims the construct, chooses the site and explains the residues it chose in `target/README.md`. On a cluster, `target/` and `TOOLS.md` (the user's record of how each tool is invoked) are afterwards copied onto the work volume. Step 4, which handles scoring, pose agreement and clustering on CPU, has three possible places on a cluster: the utility pod, a CPU-only job, or the local machine once the confidence files have been copied back.

**What stays the same.** In general, CPU steps run wherever Claude Code runs, and every step script is stored under `jobs/` with its log beside it. The batching rule also holds on both routes: one run or job per tool per batch, never one per candidate, since loading a model takes longer than scoring one more complex. A batch of 50–200 candidates is a good unit. Two light steps that always come in sequence, such as backbone generation followed by sequence design, may be chained into one run as `step-one && step-two`. Step 4 typically finishes in minutes and yields `scores/<batch>.csv`, with a row for each candidate and predictor, merged into `designs.csv`.